Someone preparing a cost estimate for a project that runs Claude on Amazon Bedrock can read about pricing from either company involved. AWS, which operates Bedrock, maintains a pricing page for the service (https://aws.amazon.com/bedrock/pricing/) and also a pricing guide within the Bedrock user guide (https://docs.aws.amazon.com/bedrock/latest/userguide/bedrock-pricing.html). Anthropic, which makes Claude, documents the subject as well. Its pricing details appear in the Claude Platform documentation under the heading "Cloud platform pricing".